Thirty pages and 10,000 words are the floors for a finished initiation report, within ranges of 30-50 pages and 10,000-15,000 words. Alongside the text, the document is expected to embed between 25 and 35 charts and include between 12 and 20 tables. It is delivered as a DOCX file, with writing in markdown listed as a pitfall and visible markdown syntax disallowed. These figures are success criteria for Task 5, the final assembly step of the initiating-coverage skill in Anthropic's anthropics/financial-services repository.